# Worked Example: A New Owner and an Empty Member List in Claude for Government

Dana's tenant administrator has created an organization in Claude for Government and named Dana its primary owner. The team cannot use Claude yet, because some items remain to be put in place. Dana opens the organization setup wizard, which is meant for owners in this position and for owners returning to finish the job.

**At the Welcome step.** Dana has noticed that her colleagues are not listed in the organization, and she looks for a place to configure single sign-on. The wizard has no such place. Single sign-on and provisioning belong to the tenant administrator. Two conditions determine whether a colleague such as Luis appears in Dana's organization:

- Luis has signed in through the tenant's identity provider.
- The tenant administrator's routing rules send Luis to Dana's organization.

If Luis signs in and still does not appear, the routing rules are the remaining condition, and those are the tenant administrator's rules, not something Dana sets in the wizard.

**At the Seat tiers step.** Dana moves ahead and finds a list of all the seat tiers available to her organization. She wants to discuss the list with her manager before going further.

**Pausing.** Dana clicks **Continue later**, which is offered on every step, and the wizard closes. Two days afterward, with the conversation behind her, she opens the organization admin portal and returns to the wizard through the setup banner.